On a film post-production studio's backlog sits a small bot: watch Slack for new channels, and switch Claude off in each one before an editor can invite it. The studio has already turned Claude on in approved channels and completed the steps that turn Claude Tag off by default.

The bot isn't needed. A Slack channel inherits its Claude Tag settings from its workspace and the organization's Slack defaults. Once **Enable Claude Tag in Slack** is off and `enabled` has been cleared on every workspace and unapproved channel that stored `true`, a channel that Claude is invited to later inherits the off default. Claude stays off there despite the invitation.

When a new project channel is approved, set it up with `enabled` set to `true` through the Claude Tag API (beta, Claude Enterprise organizations only), then attach the Bundles, or named sets of access, that it needs.